**Q: How is the HTML close page from month-end-prep laid out, and what do the status labels mean?**

A: The `month-end-prep` skill in Anthropic's Small Business plugin specifies the layout of its default HTML page. Revenue, gross margin percent and net income appear as stat tiles, each with its month-over-month change as a context line. Reconciliation results go in a table with tabular-nums amounts. The P&L narrative and the open-items checklist each get their own panel.

Every flag carries a status pill, a label with one of three levels. Good marks reconciled items. Warn marks missing receipts and uncategorized items. Critical marks unresolved settlement gaps and duplicates, where a settlement gap is a discrepancy between the ledger and a payment processor's settlements.